Lena is extending a Python travel-planning script that uses the Claude API. Claude has just replied with a short explanation and a request to run her flight-search function, and she needs to put that reply into her `messages` list before making the next call. She is unsure what to store.

For a multi-block assistant message, she should append the full response content:

```python
messages.append({
    "role": "assistant",
    "content": response.content
})
```

`response` is what `client.messages.create()` returned. Passing `response.content` as is keeps both the text block, which is Claude's readable explanation, and the tool use block, which says which function to call and with what input. Keeping both is crucial for maintaining the conversation context in later API calls, because Claude does not store the history itself and relies on what Lena sends.